In a payroll assistant, Claude asks for three browser actions in one response: open an employee's timesheet, click a field, then click submit. The page fails to load. The developer's loop has two bad options coded in, either carrying on with the clicks or dropping them silently.

Neither matches the rule for Claude's browser use tool, which requires stopping at the first failed call in a turn. A loop written by hand around the browser toolset (beta, in the Anthropic Python and TypeScript SDKs), without the SDK's tool runner, has to enforce this itself. The two clicks must not run, yet each still needs a `tool_result`.

That answer carries the call's ID, `is_error`, the call's `toolset_name`, and the exact text `Not executed: an earlier action in this turn failed.` All three results, the real failure and the two skipped calls, go back in the next `user` message.